**Q: Saving an agent gives me `fast speed not supported for model`. Self-hosted Claude Managed Agents. Oddly, my older fast agents on that model run without complaint. Why?**

That message appears when an agent sets `speed` (`Speed` in C# and Go) to `"fast"` and your server doesn't accept fast mode for its model. The save fails, so omit the field for that model.

Your older agents fit a second rule. If the server accepted fast mode when they were saved and later stopped accepting it, for example after a change of inference provider, those existing agents drop to standard speed and no error is raised. Their clean runs don't show that fast mode is active, so check whether your current provider and model combination still accepts it.